An audit of which Anthropic roles can destroy an object version for good in an Enterprise Frontier Safeguards (EFS) customer-held Amazon S3 bucket comes down to one action, `s3:DeleteObjectVersion`. Across five of the CloudFormation template's seven roles, delete rights fall out this way:

- Ingest: none.
- Read: none.
- Maintenance: soft delete only, through `s3:DeleteObject`.
- Media-erasure: version deletion in `media/` and `safeguards-data/media/`.
- Verify: version deletion in `verify/` and `safeguards-data/verify/`.

Media-erasure and verify are therefore the only two of these five that can remove a version permanently.